Alongside a finished, validated piece of brand content, the user receives a short account of the brand choices behind it, a note of any open questions in the guidelines that bear on that piece, and an offer to revise it in response to feedback. These closing actions are what Claude is instructed to do at the end of `/brand-voice:enforce-voice`, which belongs to Tribe AI's Brand Voice plugin for Claude Cowork.